Shop owners using a website-builder agent type things like "the footer looks off" and expect it fixed. The developer can't reword what users type, and the agent often replies with recommendations.

Current Claude models, including Claude 4.6 and later, follow instructions precisely, so a request may draw suggestions. A block in the system prompt makes Claude more proactive by default:

```text
<default_to_action>
By default, implement changes rather than only suggesting them. If the user's intent is
unclear, infer the most useful likely action and proceed, using tools to discover any
missing details instead of guessing. Try to infer the user's intent about whether a tool
call (e.g., file edit or read) is intended or not, and act accordingly.
</default_to_action>
```

For the footer complaint, this tells Claude to look up the details with its tools, work out the most useful fix and implement it. It also asks Claude to judge whether the owner wanted a file edit or read at all.